**Q: I'm registering a custom tool from a Claude Code mod. How do I describe what kind of tool it is, and can it return a picture or finish the turn?**

Claude Code 2.1.333 (November 30, 2026) added traits for tools that a mod registers with `$.tool.register`. The traits are read-only, concurrency-safe, destructive, runs code, a search hint, a when-to-use line and a display title.

For results, the release added two fields to a mod's `tool.run` answer. `content` gives Claude text and image blocks for the tool call, which is how a tool returns a picture. `isEnd` ends the turn after the tool call.